**Q: I'm a professor setting up Claude for Legal for our law school clinic. What do I run before the students show up?**

Two commands in the legal-clinic plugin of Anthropic's Claude for Legal repository (anthropics/claude-for-legal) are meant for the professor's setup. Start with the cold-start interview, which is the first thing to run in any Claude for Legal plugin. For the clinic it captures your practice areas, jurisdiction and supervision style. The second command builds a professor's practice-area guide, which covers intake, pedagogy posture and review gates.

```
/legal-clinic:cold-start-interview
/legal-clinic:build-guide
```

The interview writes a practice profile, a `CLAUDE.md` file that the plugin's other skills read from.